**Measuring traffic and interaction on Anthropic websites**

To study how much traffic its websites receive, how well they perform, and how people interact with the site or the Services, Anthropic relies on one particular group of cookies. The Services can be delivered without this group; its role is to improve their performance. Among Anthropic's three categories of Necessary, Analytics and Marketing cookies, these are the Analytics cookies.